What has to be written down ahead of time so that an agent can run unattended on a cron schedule? In Claude Managed Agents (beta) the list is an agent, an environment, a `schedule`, and the `initial_events` that start every run. Files, GitHub repositories, memory stores and vaults can be added when the sessions need them, and they are optional. The object that bundles all of these together is the scheduled deployment.